**Q: Since compaction shrinks the history, I figure Claude Fable 5.2 starts fresh and I can edit `tools` on the next call. Correct?**

No, a compaction does not clear the prefix check that some Claude models run. Anthropic tested this on Claude Opus 5.5 and Claude Fable 5.2 with requests that edited the system prompt or `tools` and sent earlier thinking blocks back. Those requests got the 400 error even as the first request after a compaction at a token threshold.

That first post-compaction request is a natural break for cache-invalidating changes in general, but system prompt and `tools` edits are the exception on these models. Send them in `messages` where your platform supports it; adding a tool in a message is a beta feature.